**Q: The old Claude in Slack app shows me a notice instead of answering, and I'm on Max. Our admin also wants to reuse one channel's access setup elsewhere. What changed?**

Both items appeared in the Claude Tag notes for Claude Code 2.1.334 (December 1, 2026). The release removed the earlier Claude in Slack app's remaining answers in workspaces not connected to Claude Tag, with Pro and Max accounts included, and most people there began getting a notice instead. Your Max plan doesn't exempt you. For your admin, the release added "Copy settings to…" to the menu on Slack workspace and channel pages in Claude Tag admin settings. It shares the access bundles attached there with other workspaces and channels.